**Memo: changing the model behind a feature that displays thinking**

Our product streams thinking summaries from Claude, meaning the request sets `display` to `"summarized"` inside the `thinking` field and the interface prints the summary before the answer. Before anyone changes the model ID or the hosting platform, check three things.

**1. The model is supported.** The supported IDs, by family:

- Fable: `claude-fable-5-2`, `claude-fable-5-1`, `claude-fable-5`
- Mythos: `claude-mythos-5-2`, `claude-mythos-5-1`, `claude-mythos-5`, `claude-mythos-preview`
- Opus: `claude-opus-5-6`, `claude-opus-5-5`, `claude-opus-5`, `claude-opus-4-8`, `claude-opus-4-7`, `claude-opus-4-6`, `claude-opus-4-5-20251101`
- Sonnet: `claude-sonnet-5-6`, `claude-sonnet-5-5`, `claude-sonnet-5`, `claude-sonnet-4-6`
- Haiku: `claude-haiku-5-5`, `claude-haiku-4-5-20251001`

**2. The interface can handle the timing.** Claude Opus 5.6 and Claude Sonnet 5.6 send the summary once reasoning has finished. A move to either model means users wait through a pause and then see the summary. Thinking titles are the feature for showing status during that wait.

**3. The platform offers the feature.** Streaming thinking summaries is stable on:

- the Claude API
- Claude Platform on AWS
- Amazon Bedrock
- Amazon Bedrock (bedrock-runtime)
- Claude Models on Google Cloud (Anthropic managed)
- Claude Models on Google Cloud (Google managed)
- Microsoft Foundry

For reference, a Python SDK request to `claude-opus-5-6` asks for the summary with `thinking={"type": "adaptive", "display": "summarized"}`.